**Decision guide: one Claude prompt or a chaining workflow?**

A chaining workflow handles a big task through a series of smaller, ordered steps, with several focused requests to Claude in place of one. The questions below help determine whether it fits a given job.

**Is the task complex, with many constraints?** Chaining is particularly useful here, because the requirements no longer have to be satisfied in a single pass.

**Is Claude following the requirements only some of the time?** Inconsistent compliance is another strong signal. A common case is technical article writing, where a developer keeps appending "DO NOT" lines to a prompt. Even with many such lines, Claude may still occasionally add emojis, state that it is an AI, or keep an unprofessional tone. Lengthening the list further is no guarantee of a fix, so splitting the work into steps is the better move.

**Does the application need to check or transform results partway through?** A chain exposes each intermediate output, so it is a good choice when outputs should be processed or validated before the next step starts.

**Do particular aspects of the job need undivided attention?** When tone, research or some other facet of a larger task needs sustained focus, it can be given a request of its own.

**Must the pieces happen in order?** Chaining is meant for large tasks that break into non-parallelizable subtasks, ones that cannot run simultaneously and are therefore executed one after the other. Drafting an article and then revising it is an example, since the revision needs a draft to work on.